Support tickets at a podcast app often ask one thing: "Why was my comment taken down?" The current filter returns only a score, so support agents reread each removed comment and guess at the cause before replying to the listener.

Claude suits content moderation that needs interpretable reasoning, meaning decisions that come with an explanation a person can follow. Claude can generate detailed and coherent justifications for its moderation decisions, which an application can provide to users or to regulators. This transparency is important for building trust and ensuring accountability in moderation practices.

For the podcast app, the developer writes a prompt that defines the moderation needs and asks Claude to justify each flagged comment. The justification can then be shown to the listener who posted it. Explanations add output tokens, so a team that does not need them can reduce output by leaving them out of the response.